The `build-zoom-contact-center-app` skill in the partner-built Zoom plugin lists high-level scenarios for Zoom Contact Center. One is an agent side-panel app that stores notes per `engagementId` and survives context switching. Another is browser chat or video campaigns launched from web tags. A third is a native mobile customer app for chat, video or scheduled callback. The skill points to `scenarios/high-level-scenarios.md` for details.